**What does `ANTHROPIC_WORK_SECRET_FILE` expect: the secret itself or a location?**

A location. For a production worker on a self-hosted Claude Managed Agents server, `ANTHROPIC_WORK_SECRET_FILE` holds the path of the file that contains the work item's secret, the credential the server accepts for that worker's one session. If your setup comes from self-hosted sandboxes, use it at the point where that setup sets `ANTHROPIC_WORK_SECRET`: put the secret in a file and set `ANTHROPIC_WORK_SECRET_FILE` to the file's path.

Permissions matter. Only the container's user may be able to read that file. Also leave `ANTHROPIC_ENVIRONMENT_KEY` out of the session's container, because the secret takes its place there.